**`slack_workspace_claimed` and `slack_workspace_claim_revoked`**

`slack_workspace_claimed` is a Claude Compliance API activity type recording that a Slack workspace or Enterprise Grid organization was connected to the organization for Claude in Slack. `slack_workspace_claim_revoked` records the reverse, a Slack workspace or Enterprise Grid organization being disconnected from the organization. Both are values of the `activity_types[]` filter on `GET /v1/compliance/activities`.

```
GET /v1/compliance/activities?activity_types[]=slack_workspace_claimed
```